**Plugins in Claude Code**

Plugins bundle and share feature sets in Claude Code. They are a packaging mechanism for the extension features, the additions that customize what Claude knows, connect it to external services, and automate workflows. Plugins work together with marketplaces, which host and distribute plugin collections. One concrete case is code intelligence, which connects Claude to a language server: the LSP tool is inactive until you install a code intelligence plugin for your language.